**Reading organization setting changes in the Claude API compliance activity feed**

The Claude API endpoint `GET /v1/compliance/activities` returns a paginated list of activities for the caller's tenant. The tenant is the parent organization or, when there is no parent, the organization itself. One kind of activity in the response's `data` array is `ClaudeOrganizationSettingsUpdated`, which reports changes to organization settings.

This activity holds an array named `updates`. Each entry names the setting that changed in its `type` field and can carry two values. `previous_value` is what the setting held immediately before the change, and `current_value` is what it held immediately after. Both fields are optional and both can be null, so a reader should not assume that either one is present.

Many settings use a plain boolean for these two values. Four examples follow:

- `managed_agents_enabled` records a change to the organization's managed agents setting.
- `files_api_enabled` records that the Files API was turned on or off for the organization.
- `skills_api_enabled` records the same kind of on-or-off change for the Skills API.
- `claude_academy_inference_enabled` records a change to the setting that lets members use Claude in Claude Academy.

For all four, `current_value` and `previous_value` are each an optional boolean or null. An entry showing that the Files API was switched on looks like this:

```json
{
  "type": "files_api_enabled",
  "previous_value": false,
  "current_value": true
}
```

The same pair of values in the opposite order, under `skills_api_enabled`, would show the Skills API being turned off for the organization.